**Default thinking or fast mode?**

Default thinking on Claude Platform means that Claude reasons when a request calls for it and that the response omits the text of the reasoning. It is the right setting to keep under these conditions: the app shows users only answers, and the quality and cost of those answers meet your needs. Fast mode addresses a separate wish. Use it when you want the same response written sooner.